The matter-workspace component of Privacy Legal, a plugin on the Claude marketplace, manages matter workspaces. It can create, list, switch or close them, and it can detach to the practice level. A matter workspace keeps one client's or one engagement's context separate from every other. The plugin's listing describes this separation as intended for multi-client practitioners.